To make its settings screen load faster, a veterinary appointment app builds the "Connect Claude" link once and caches it. Clinics that click it later, or click it twice, land on an error page, and the app's callback logs show nothing.

The link carries a `request_uri`, which Claude Platform OAuth (beta; behavior can change) issues when the back end sends its authorization parameters ahead of time in a pushed authorization request, or PAR. A `request_uri` lasts 10 minutes and works once. When it has expired or was already used, `auth.claude.com` displays an error page and doesn't redirect the browser, so no error ever arrives at the redirect URI.

The way forward is a fresh start: send a new request to `https://auth.claude.com/v1/oauth/par` for each attempt, ideally when the clinic clicks the button.